**Will I lose token usage or batch requests if I set up only one kind of Claude tracing?**

*We mostly care about token usage, and a lot of our traffic goes through batches.*

Either kind covers both needs. Claude Platform offers OpenTelemetry SDK tracing (spans from the Anthropic SDK) and OpenTelemetry API tracing (spans from the Claude API), and each one captures these four things on its own:

- Messages API requests
- Message Batches API requests
- Sessions API requests
- Token usage

They are also captured when the two kinds run together. The choice therefore turns on other points, such as which tools you need to see. Client coverage differs as well: SDK tracing covers only clients that use the Anthropic SDK, while API tracing covers any client.